Dana, an editor at a small publishing house, went looking for her monthly recap in Claude and couldn't find it. A week earlier she had switched off the setting that lets Claude remember context from her chats, and she hadn't connected the two events.

Her publishing house is on Claude's legacy memory experience, which a small number of Team and Enterprise organizations still use. In that experience, turning memory off also hides the monthly recap, so the missing recap follows directly from her change.

The memory toggle is in Settings > Your Claude, or in Settings > Capabilities in the older Settings layout. Dana can enable memory there again when she needs it. Anyone on legacy memory who reads the monthly recap should expect it to be hidden once memory is turned off.